A user's first prompt on a fresh install would otherwise wait a few seconds while the device is attested with Apple, a once-per-install step of App Attest authentication in the Claude for Foundation Models Swift package (beta, OS 27 betas). Two calls start that step early. `session.prewarm()`, called on the `LanguageModelSession`, is a fire-and-forget hint with no error reporting. The other call throws on failure, so the app learns about an unsupported device or an unregistered client ID before the user's first prompt does. An app that needs to respond to such failures should run it at launch on its `ClaudeLanguageModel`:

```swift
try await model.authenticateIfNeeded()
```